A drug safety associate sees that one participant took only part of a single dose before leaving the study, and another received the opposite arm's treatment. She needs to know whether, and under which arm, their side effects are counted.

Both are counted under the Safety population defined by the clinical-trial-protocol skill in Anthropic's anthropics/healthcare repository. It includes all participants who received at least one dose, or a partial dose, of study intervention. They are analyzed according to the treatment actually received, called as-treated, so the second participant appears under the treatment they got. People randomized but never dosed are excluded. This is the primary population for all safety analyses.

The skill also defines an optional Evaluable population: participants with valid baseline and post-baseline measurements for a specific endpoint. It is used for sensitivity analysis of that endpoint.